Claude Models on Google Cloud (Anthropic managed), Claude Platform on AWS and the Claude API form one availability group for search results, the feature that passes your own text to Claude in `search_result` blocks. On all three, the Messages API is Available and Managed Agents is Available, each with all models. Managed Agents still takes the blocks only in tool results, and its `agent.message` events don't include citations.